**Q: Someone forwarded me a piece called "Zero risk isn't the job." Who wrote it, and what does it cover?**

The full title is "Zero risk isn't the job: a CISO's guide to agentic AI," and the author is Jason Clinton, Anthropic's Deputy CISO (CISO stands for chief information security officer). In it, Clinton shares the lessons his team learned while adopting agentic AI, together with the risk assessment framework the team developed for building and deploying agents securely. He describes three aims for the article: to share the framework for evaluating agents for security risk, to explain what "bounded" risk means in practice, and to preview where his team's work is headed.